A podcast-summary pipeline on Amazon Bedrock splits work between two services. One sends the first request to Claude, and a separate worker with its own cloud identity picks up anything that was refused. The developer plans to pass the refusal's discount token through a queue.

That token belongs to fallback credit, a beta Claude Platform feature (header `fallback-credit-2026-07-01`) that bills a retry on another model at cache read prices. Amazon Bedrock has no workspaces, so there the token is bound to the caller identity. This holds for bedrock-runtime as well, and for Claude Models on Google Cloud (Google managed), which has no workspaces either.

Because of that binding, the pipeline should send the retry under the same caller identity that received the refusal. The first service can do the retry itself, or the worker can call as that identity.